**Worked example: mapping a large data job onto the Domino Data Lab plugin for Claude**

Suppose a data science team keeps raw files in AWS S3, wants to process them on a cluster in Domino, and plans to let a second project use the results. The Domino Data Lab plugin in the Claude marketplace is meant for such teams. Its listing offers full platform support across workspaces, jobs, model deployment, experiment tracking, GenAI tracing, Spark/Ray/Dask and app deployment. Three of its components match the three stages of this job.

*Stage one: reach the files.* The team's workload must connect to an external data source, which is the subject of `domino-data-connectivity`. That component covers AWS S3 by way of the Mountpoint CSI driver. It also covers External Data Volumes and credential propagation with AWS IRSA and Azure Entra ID.

*Stage two: process the data.* The team has to pick among Apache Spark, Ray and Dask. Choosing between these frameworks is one topic of `domino-distributed-computing`, which also covers cluster configuration and on-demand clusters. If the team selects Spark and works in PySpark, the same component covers PySpark usage.

*Stage three: store and share the output.* Domino Datasets are, in the listing's words, "high-performance, versioned filesystem storage." The `domino-datasets` component covers creating a dataset, taking snapshots to version it, sharing it across projects, and mounting paths such as `/domino/datasets/`.